**Handing off an unrelated task in the middle of a session**

While Claude migrates a database schema for him, Andre remembers that the project's README is out of date. He would rather not mix the two jobs in one conversation.

Nested sessions fit this. Claude Desktop v2.42304.0 (2026-10-15) added them to local and SSH sessions in Code, and at that release they were not yet in third-party deployments. Claude can start a task in a separate session, which appears under the original session in the sidebar and reports back to it. The README work can sit beneath the migration session, and its result returns there.

Andre has a say in how such requests are handled. In Settings > Claude Code, he chooses what happens when he asks for an unrelated task.